**The `error` field of `McpServerStatus`**

`McpServerStatus`, which describes the status of an MCP server in the Claude Agent SDK for TypeScript, received an `error` field in version 0.2.0, dated 2026-01-07. MCP is the open standard that these servers follow. The new field was intended for failed MCP server connections.